You can register an approval for the Claude Approvals check by commenting on the pull request, provided you have write access. By default the comment applies to the latest commit. To point it at a particular commit, append that commit's full SHA, which is mandatory when the pull request comes from a fork. The comment must be new and must contain no other text. The command that does this is `@claude approve`.